**Looking up Salesforce schema information**

Checking whether a Salesforce object is `queryable`, `createable`, `updateable`, `deletable`, `custom` or `searchable` takes only a lightweight call, the global describe at `GET /sobjects`. Field-level detail needs more: each entry's `type`, `length`, `createable`, `updateable`, `nillable`, `picklistValues`, `referenceTo` and `relationshipName` sit in `fields[]`, alongside `childRelationships[]` and `recordTypeInfos[]`. All of that comes from `GET /sobjects/{type}/describe`, a heavy call whose result should be cached, according to the Salesforce plugin's API reference in Anthropic's claude-tag-plugins repository.